A travel publisher's developer splits guidebook chapters at sentence endings for a question-answering tool, and the retrieved passages read well. Then he feeds in a technical manual full of code samples, and the pieces break in odd places.

He is using sentence-based chunking, one way to divide documents for RAG (Retrieval Augmented Generation). The Claude Academy course "Claude with Amazon Bedrock" describes it as a good balance of context and meaning that works well for most prose, which makes it a sound choice for the guidebooks. Its known weakness is code or technical documents that use periods in unexpected ways. The course's Python splitter, `re.split(r"(?<=[.!?])\s+", text)`, cuts wherever whitespace follows such punctuation.

For the manual, he can switch to character-based chunking, which works with any document type, or section-based chunking if the file is well structured.